**Questions a founder might raise, answered from the launch-your-agent interview guide**

launch-your-agent is Anthropic's Claude Code skill for building agents on Claude Managed Agents (CMA). Its interview guide covers several limits and routes that a founder may not expect.

*Can the agent reach a service that exists only on an internal network?*
The route is an MCP tunnel. It is in research preview, and the skill's instruction to Claude is "flag, don't promise".

*What happens with sensitive inputs?*
Claude is told to remind the founder that the sandbox and Anthropic store session data, since there is no ZDR (zero data retention). For v0, the first version of the agent, synthesized data is fine.

*How does the agent handle PDFs, spreadsheets or a specific SDK?*
An input that requires heavy parsing libraries is handled through the environment's `packages` setting, which covers pip, npm, apt and similar managers.

*Where does knowledge from earlier runs go?*
Preferences, past decisions and notes on what worked belong in a memory store, the primitive for knowledge that accumulates across runs.

*Do CMA webhooks start a run when a customer signs up?*
They serve the other direction, notifying the founder's app of session lifecycle. To start work when a customer signs up, a PR opens or an email arrives, the app's own webhook handler calls the CMA API, either creating a session or calling `deployments/run`.

*Why can't a scheduled kickoff contain a calendar date?*
Each run of a scheduled deployment replays identical `initial_events`, so a literal date would be repeated unchanged every time. The skill requires relative wording, such as "today" or "the last N days as of this run", in anything reused on a schedule, including the kickoff text that starts the run and the system prompt.